`registration_pending` describes a partly finished outcome in the Plugins API for Claude Enterprise organizations. It arrives with status 503 in `error.details.error_code` and says that the plugin's files were stored, while the plugin's skills could not yet be made available to members. The error status therefore does not mean that the files were lost.

```json
"details": {
  "error_code": "registration_pending"
}
```